`ClaudeSDKClient` is the part of the Python Claude Agent SDK that maintains conversation history across multiple queries. It is imported with:

```python
from claude_agent_sdk import ClaudeSDKClient
```

Because the history persists, a later question can build on what an earlier one found. The SDK's standalone `query()` function lacks this ability, since it is stateless and each call is independent. `ClaudeSDKClient` is therefore the choice for iterative research of the form "find X, then analyze Y based on what you found".